Which letters should be capitals? Hana is naming new public members for a contribution to anthropics/anthropic-sdk-csharp, the official Anthropic SDK for C#, and nearby generated code spells one word `ID`.

The repository's REVIEW.md reports as Important a new hand-written public name, parameter or option with a word in the wrong case. Its rules for PascalCase and camelCase are these:

- An initialism, an abbreviation made of first letters, is written like a word (`ApiKey`, `AwsClient`), unless it has two letters (`IPAddress`).
- `Id` and `Ids` are used, even where generated code has `ID`.
- A product name that isn't an initialism keeps its capitals (`GitLab`).

Hana writes `Id` in her new member. A name is exempt when it overrides or implements an existing one, or when it is the same option on another client.